A pest control company has an older scheduling agent with an operation named `ant__schedule_visit`, which its own backend carries out. A developer tries to make a small change to the agent, and the update is not accepted.

Claude Managed Agents (beta) does not allow new custom tool names to begin with `ant__`. Custom tools are the user-defined operations that your application runs. An existing tool might still carry that prefix, and an agent that has one accepts an update only if the update sends `tools` (`Tools` in C# and Go) without that name.

The developer's next update therefore has to deal with the tool, whatever else it changes. He can rename it, for example to `visit_schedule`, or remove it, and he must include the resulting `tools` list in the update.